Will running the provisioning step on every deploy leave a pile of duplicate tunnels? A developer automating releases for a recipe app's kitchen assistant is considering a marker file that blocks the second run.

For MCP tunnels on Claude Platform (research preview), `setup init` already remembers its tunnel. With neither `--tunnel-id` nor the `TUNNEL_ID` environment variable set, the first run creates a new tunnel. On re-runs, a tunnel ID already stored in the output is reused, so repeated deploys against the same `--output` destination keep the same tunnel. With no ID supplied and none stored, a new tunnel is created.

When a tunnel already exists and the setup component should attach to it, pass its ID, which begins with `tnl_`:

```bash
docker compose run --rm setup init --api-url "$API_URL" --output dir:/path --tunnel-id tnl_...
```

Here `tnl_...` stands for the tunnel's full ID.